**A change of target after a plateau**

A change of target is what `/claude-api hillclimb` offers before stopping, once the original goal for a Claude-powered app has plateaued. The candidate is the untried guardrail metric or perf field with the most headroom. The analyzer subagent is pointed at it for another round, under the constraint that gains already won do not regress. The user is asked first, having set the goal and possibly considering it done. The loop stops only when no metric has obvious room, or it reports the best result so far and asks.